A developer runs a recipe website where Claude drafts the introductions to each dish. She wants that generated text to be marked as machine-written, and she has started sketching a scheme of her own that would stamp every draft before it is saved.

Claude Platform already has a mechanism aimed at her goal: Anthropic's text watermark. Text generated by supported Claude models carries this watermark, which marks the output as AI-generated content. The word "supported" matters, so her first step is to confirm that her model and platform appear in the support article "How Claude marks AI-generated content." On a covered model and platform, the watermark needs no change to her requests or response handling. If she relies on it, she should also check whether her requests set `temperature`, `top_p`, or `top_k`, because non-default values can affect the watermark on some models.